The `/ai-governance-legal:customize` skill in Anthropic's claude-for-legal repository tells Claude never to delete a section of the AI governance practice profile. If the user wants to "remove" something, Claude is to set it to `[Not configured]` and explain what that means for the plugin's behavior. The skill's example: "Removing your escalation chain means `/use-case-triage` will flag escalation-worthy items but won't route them to a specific person."